**Worked Example: A Paid Account Goes Quiet**

This hypothetical case applies the signals guide from the Common Room plugin's account-research skill to one paying customer. The guide lists types of account activity, called signals, and states what each one means.

A rep reviewing the account finds that logins have fallen and usage is now minimal. The guide reads a login frequency drop as a risk of disengagement or churn (losing the customer) that needs proactive outreach. A spike would have meant increased engagement and a follow-up to understand why.

The rep then checks community activity, which the guide labels 2nd-party. A new post would show someone actively engaged with a question or idea. A reply or reaction would show community participation, and a new forum thread would reveal a person seeking help or sharing feedback, who could be engaged directly. The account has none of these. Under the guide, that absence counts: minimal usage plus no community engagement at a paid account is a risk indicator.

Relationship signals come next. The account has had no meeting in 90+ days, which the guide describes as a cooling relationship that warrants a check-in. A recently logged meeting would instead have shown an active relationship with context available. The CRM holds no open opportunity; if it did, the guide would call that an active deal to coordinate with the AE (account executive). The account's champion, its internal supporter, has just changed jobs, which the guide classes as either a relationship risk or an opportunity.

Falling logins, community silence and the meeting gap all point the same way. The guide holds that several signals in one direction are much stronger than any one alone, so the rep treats the account as at risk and reaches out.